# Design note: running `claude -p` across repositories from other authors

**Goal.** A batch script clones many repositories and runs Claude Code on each with `claude -p`.

**The risk.** Repositories can define hooks, which are commands Claude Code runs automatically at lifecycle events, in their `.claude/` settings files. The workspace trust dialog is where a user normally approves a folder, but a `-p` run is non-interactive: Claude Code skips the dialog and treats the folder as trusted. A cloned repository's settings-file hooks would therefore run without anyone having trusted it. Moving the job to an SDK session wouldn't change this, because SDK sessions, `--init-only` runs, and sessions with piped or redirected stdout are non-interactive too.

**Options.** Three precautions are available: review each repository's `.claude/` settings files, start with `--bare`, or switch hooks off for the run. Manual review doesn't suit a large batch, so the script disables hooks:

```bash
claude -p "Summarize this repository" --settings '{"disableAllHooks": true}'
```

**A separate case.** Hooks declared in the frontmatter of a project subagent follow a stricter trust rule than settings-file hooks, so the behavior of one kind shouldn't be inferred from the other.

**Hooks we write for our own repositories.** These meet five requirements:

- Inputs are validated and sanitized.
- Shell variables are always quoted, as `"$VAR"` and not `$VAR`.
- File paths are checked for `..` to block traversal.
- Scripts are named by absolute path.
- Sensitive files such as `.env`, `.git/`, and keys are skipped.